**Newbie question. I thought a "beta header" was just a version label for logging. Does it actually change what I can do on Claude Platform?**

It does. On Claude Platform, a beta header gives you access to experimental features and new model capabilities before they become part of the standard API. It is therefore an access mechanism rather than a passive label. Claude Managed Agents is a concrete case. Its agent toolset, the built-in tools such as `bash`, `edit` and `grep` that Claude can use autonomously within a session, is in beta on every model, and the beta header it requires is `managed-agents-2026-04-01`.